Claude Sonnet 5.6 and Claude Haiku 5.5 are current models with lower base prices than Claude Opus 4.6, which costs $5 input / $25 output per million tokens. Claude Sonnet 5.6 costs $2 / $10 and has an October 2026 reliable knowledge cutoff. Claude Haiku 5.5 starts from $0.10 / $0.50, with a June 2026 cutoff. Each has a 1M-token context window, 128K max output, and a default effort of `medium` on the Claude API.